**Q: I assumed one delete permission would cover removing Zoom Contact Center inbox messages, whether it's one message or a bunch. Is that right?**

No, there are two, and they differ by one letter. According to the granular OAuth scopes reference in Claude's Zoom plugin (part of `anthropics/knowledge-work-plugins`), the "Delete an inbox message" endpoint needs the singular scope, while "Delete inbox messages" and "Delete an inbox's messages" need the plural one:

```
contact_center:delete:inbox_message:admin    # one message
contact_center:delete:inbox_messages:admin   # multiple messages
```

Reading is simpler. Listing messages uses `contact_center:read:inbox_messages:admin`, both for all of an account's inbox messages and for the messages of a single inbox. An app that deletes messages both ways needs both delete scopes.